Having dumped a freshly created session to the screen, the engineer behind a meal-planning app hunts through it for anything that names the workspace. She wants to assemble a link to the session's live trace in the Anthropic Console, and her API key belongs to a workspace other than the organization's Default one.

The search will come up empty. A Claude Managed Agents session response has no workspace field, and the Console offers no session route that works without a workspace, so the link cannot be built from the session ID alone. The address has this form:

`https://platform.claude.com/workspaces/{workspace}/agents/sessions/{session_id}`

For `{workspace}` she needs the workspace's ID. She can read it from the URL bar while in the Console, or expose it as a configuration value next to the API key so that her code can fill it in. `default` fits only keys from the Default workspace.